Operational telemetry from Claude Code falls outside the customer's key whenever Claude Code reaches Claude through a proxy or LLM gateway, meaning a custom `ANTHROPIC_BASE_URL`. An organization using customer-managed encryption keys (CMEK) on Claude Platform that prefers to stop this telemetry needs a single environment variable with the value `1`. Its name is `DISABLE_TELEMETRY`:

```bash
DISABLE_TELEMETRY=1
```